A researcher has cloned a stranger's project and assumes an automated review will be walled off from his machine. The attack surface analysis in the Claude Security plugin for Claude Code gives no such guarantee. Its agents are told to read the code, to build, install and run none of it, and to make no network call. These are instructions, not an enforced boundary.

The analysis runs in his session under the same trust model as a scan: it works under his permissions, the plugin adds no isolation of its own, and the directory's `.git/config`, `.claude/` settings and hooks, and `CLAUDE.md` all apply as in any other session. The skill pre-approves reads of any file, and it pre-approves no write and no command. The plugin is described as a natural fit for code the user controls.